To learn what a model can do, code on the Claude Agent SDK for TypeScript reads capability fields in the model info. Effort support, the supported effort levels and adaptive thinking support appear as `supportsEffort`, `supportedEffortLevels` and `supportsAdaptiveThinking`, all from version 0.2.49. Fast mode support appears on `ModelInfo` as `supportsFastMode`, from 0.2.69. To learn which `model` and `effort` values were resolved at runtime, the place to look is the section that 0.2.72 added to `getSettings()`, called `applied`.